**Older Claude Code refuses model switches over unknown managed-plugin hooks**

An organization's managed plugins can deliver PreModelSwitch hooks, which rule on model switches. On versions earlier than v2.1.323, Claude Code blocks a switch if it can't determine which of those hooks the plugins provide. An update ends the blocking, but it doesn't make a failed plugin's hooks run. For that, repair the plugin or contact your admin. To investigate, launch `claude --debug` from the shell, change models, and open the debug log. The message states what failed and then continues with `so organization-managed PreModelSwitch hooks could not be checked`.